`/brief`, the skill included with the Legal plugin for Claude Cowork, has two modes of use. Daily mode sorts the user's morning and leaves the result as a short memo. Topic mode runs on demand and answers a single specific question, such as whether a feature change reopens an earlier review. Both modes belong to the same skill.